Patent freedom-to-operate matters are particularly common candidates for clean-team or heightened confidentiality, so the marking in a matter's `matter.md` is respected and other matters' files stay unread unless `Cross-matter context` is `on`. With matter workspaces enabled, output is written to `~/.claude/plugins/config/claude-for-legal/ip-legal/matters/<matter-slug>/`, and if no matter is active the user is asked to say `practice-level` or run:

```
/ip-legal:matter-workspace switch <slug>
```

In-house users have workspaces off by default. These rules belong to the fto-triage skill in the ip-legal plugin of Anthropic's claude-for-legal repository.